For the AWS re:Invent 2025 demo, Anthropic built an autonomous agent system that turns GitHub issues into full-stack applications, running on the Claude Agent SDK and AWS Bedrock AgentCore. One application specified for that agent to build is a JIRA-like project management tool named Canopy. Its specification sits at `prompts/canopy/BUILD_PLAN.md` in the repository `anthropics/riv2025-long-horizon-coding-agent-demo`, which has since been archived and receives no further maintenance.